**Every `@Claude` mention in one Slack workspace goes unanswered**

Suppose nobody in a Slack workspace can get a reaction or a reply from `@Claude`, in channels or in DMs, and no one changed anything on the Claude side. The fact that no admin touched the Slack settings doesn't rule out Slack as the cause, because Slack is able to withdraw an app's access to a workspace with no admin involved. For Claude Tag, this pattern of total silence points to the Claude app having lost its Slack authorization for that workspace.